A platform engineer has grown a small deployment into many containers that serve many conversations at once. Some saved conversation data has started to go missing, and she wants to know where to look.

The Modal hosting guide in Anthropic's claude-cookbooks repository warns about this case. By default the research agent's deploy script, `modal_app.py`, keeps session transcripts on a `modal.Volume` mounted at `/data`, and `modal.Volume` has explicit commit semantics. If a workload has many sandboxes writing many sessions concurrently and writes are lost, the guide recommends switching to a `SessionStore` backed by Modal `Dict` or by an external store.

The advice is conditional on that concurrent workload and on actually seeing lost writes, and her deployment meets both conditions. The guide notes that this is also what the Tier 3 Kubernetes deployment uses.